A QA analyst at a travel company is puzzled. Her chatbot's replies contain only true statements, yet she suspects some should count as failures: one lists two of three baggage rules, and another answers a neighboring question instead of the one asked.

The Claude Cookbook's Retrieval Augmented Generation guide (published July 2, 2024) shows a grading model that failed both kinds of reply. In its recorded end-to-end evaluation, Claude 3.5 Sonnet judged answers written by Claude 3 Haiku against reference answers. When an answer named Canada and Europe but left out the United States, the judge returned `<is_correct>false</is_correct>` because one of three regions was missing. When another answer described text and code generation and tool use, while the reference named question answering and text analysis, the judge called those capabilities valid but still marked the answer incorrect. The run used older models.